**Q: I already use projects in Claude. Aren't skills basically the same thing?**

They differ in what they supply and in when it loads. A project gives Claude static background knowledge, and that knowledge is always loaded when you start a chat within the project. A skill, which is a folder of instructions, scripts, and resources, gives Claude a specialized procedure that activates dynamically when needed and works everywhere across Claude.

Choose a project for background material that every chat inside it should have. Choose a skill for a procedure, such as your format for meeting notes, that Claude should apply whenever that task comes up, wherever you are in Claude.